Revenue Mix & Customer Profile is the third part of the S&P Global Corp Dev (corporate development) tear sheet, and it has two pieces. The first is a revenue-by-segment table, included if segment data is available, with the columns Segment, Revenue ($M), % of Total and YoY Growth. The second is a qualitative customer analysis of 2-3 sentences. That paragraph sits below the table, or replaces it when segments aren't available.